A returning customer should meet an AI agent that already knows their history and which issues have been resolved, according to Sendbird software engineer Clara Park. She contrasted that goal with the market as she saw it when speaking to Anthropic: "Most agents in the market still start every conversation from zero." Closing that gap, she said, turns a support interaction into a relationship with the brand. Among Delight.ai's planned directions, Park gave this one the name memory.